Amara, the only engineer at a small nonprofit, wants colleagues to ask her research agent a question and then keep asking follow-ups from an internal page. She expects to write a large backend and has set aside two weeks.

The piece she needs is small. The Claude Cookbook recipe "Hosting your agent" includes `hosting/server.py`, a FastAPI app of roughly 100 lines of Python. It stays running, accepts follow-up messages and resumes the matching Claude Agent SDK session, meaning the stored conversation those messages belong to. It does nothing beyond that.

In particular, it does not authenticate anyone. The app checks the format of the `session_id` it receives and trusts whoever sent it. Amara has to place a gateway in front of it to handle auth, and the recipe's third tier, Kubernetes, shows where that gateway goes.